Marketers who spin up campaigns often want their brief template and brand voice to stay attached as they move from one campaign to the next in Claude Cowork. The way to get that is to go one level above a single campaign's folder, to the parent Campaigns folder, and create a project from it.